**Asking for a bigger allowance from inside the app**

Mei, a product designer, is close to her weekly spending cap in Claude Desktop and usually chases an admin over chat for an increase. A friend at another company says there is a button for that, but Mei can't find one.

The button is **Request more**, available in Claude Desktop 20.10192.0 or later to users of a Claude apps gateway who are at or near their own weekly or monthly spend limit. It appears only if all of these are true:

- The gateway's version supports these requests.
- The gateway's configuration sets `admin_groups` and doesn't set `blocked_message`.
- The user isn't a member of `admin_groups`.

Mei's admin finds `blocked_message` set in the gateway's configuration, which alone keeps the button hidden. With it removed and the other conditions met, Mei can click **Request more** to ask for a higher limit.